**Wrike plugin for Claude: tools for finding and reading work**

The Wrike plugin for Claude, which connects Claude to a Wrike workspace, includes five tools for finding and reading work:

```
search_items
get_item_details
get_items_children
search_spaces
get_my_inbox
```

As the names indicate, two of them search, one across items and one across spaces. The other three retrieve something: the details of an item, the children of items, and the user's own inbox.